**`fallbacks` is set, yet the refusal came straight back**

A refusal reaches the client even though the request listed `fallbacks`. If that request was continuing a paused turn, this is expected, because resuming requests don't fall back when server-side fallback is combined with the Claude API's Resumable Messages beta. The client should begin the turn anew. One exception may apply: moving the turn to another model with a retry can be possible when the earlier pause was `pause_turn`.